**Worked example: giving Claude Code access to a team file share**

A team keeps design files on `\\server\share`. One developer uses Windows and another uses Linux, and both want the share as a Claude Code working directory.

*First attempt on Windows.* The developer runs `/add-dir` with the UNC path and Claude Code refuses it. It does so without looking the path up, because a lookup can contact the named host, and on Windows that contact can send the host the user's credentials.

*Second attempt.* A junction from a local folder to the share looks like a way around this, but it fails too. Claude Code also refuses local paths that reach a network location through a junction or symbolic link.

*What works.* Mapped drive letters don't count as network paths, and neither do `\\wsl$` paths. In PowerShell, the developer maps the share and passes the drive when launching:

```powershell
net use Z: \\server\share
claude --add-dir Z:\
```

The drive belongs on the launch command, because a drive letter added mid-session does not yet carry remote-read trust.

*On Linux.* The second developer tries the automount path `/net/<host>`. Claude Code refuses it unless the session was launched from a directory under that host's automount, and even then reads there pass through the network path check. The fix on Linux, as on macOS, is to mount the share at a local path and add that path.

*Cleanup.* The UNC path was also listed in `permissions.additionalDirectories`, so the team deletes it from the settings file that holds it.